`SDKAuthStatusMessage` is emitted by the TypeScript Agent SDK (`@anthropic-ai/claude-agent-sdk`) during authentication flows. Its `type` is `"auth_status"`. The message has a boolean `isAuthenticating`, an `output` field that is an array of strings, and the identifiers `uuid` and `session_id`. The `error` string is the only optional field in the type.

```typescript
type SDKAuthStatusMessage = {
  type: "auth_status";
  isAuthenticating: boolean;
  output: string[];
  error?: string;
  uuid: UUID;
  session_id: string;
};
```